A developer at a shipping company keeps answering staff questions by opening a long operations report and scrolling to the right part. She wants a program that finds the relevant passages for any question.

Retrieval-augmented generation (RAG) fits this need, and the Claude Academy course "Building with the Claude API" builds it in Python in five steps:

1. Chunk the text by section, so the document becomes manageable pieces.
2. Generate an embedding, a numeric representation of text, for each chunk.
3. Create a vector store and add each embedding to it.
4. Generate an embedding for the user's question.
5. Search the store to find the most relevant chunks.

Steps 1 to 3 work on the document, and steps 4 and 5 work on the question. This version handles basic cases well, though some scenarios need further improvements.